**Q: How many tools does the OpusClip plugin for Claude have? Naming convention?**

Its Claude marketplace listing shows 24 tools, and every name begins with the prefix `opusclip_`. Three examples from the top of the list:

```
opusclip_whoami
opusclip_get_usage
opusclip_list_brand_templates
```

The remaining 21 names refer to projects, upload links, clips, transcripts, editing scripts, censor jobs, collections, social accounts, social copy, post tasks and scheduled publishing. Those areas match what the listing says OpusClip does: it turns long videos into ready-to-post short clips inside Claude, starting from a video file or YouTube URL and ending with a clip scheduled or published to a connected social account.